The agri-mcp.tcit.cl connector, listed in the Claude marketplace, lets Claude maintain catalogs in AGRI, a cloud farm-management platform. Its listed tools for creating catalog entries include the following seven:

```
agri_create_cost_centers
agri_create_employees
agri_create_paddocks
agri_create_products
agri_create_providers
agri_create_task_types
agri_create_warehouses
```

They match the seven catalogs that the listing names: cost centers, employees, paddocks, products, providers, task types and warehouses.